**Q: As far as I know, `/reload-plugins` only works in an interactive Claude Code terminal. Is there any way to reload plugins in the desktop app or with `-p`?**

With Claude Code v2.1.260 or later, `/reload-plugins` also runs in sessions without an interactive terminal, such as the desktop app, the Agent SDK, and non-interactive mode with `-p`.

These sessions have limits. The reload doesn't connect or disconnect plugin MCP servers, so those changes take effect in your next session, and the summary line omits the plugin MCP server count. The command also runs only when you type it into the session yourself, for example in the `-p` prompt or the desktop app's prompt box. Arriving through Remote Control or a relayed Slack message, it reloads nothing.